"Your practice profile learns" is the closing note of the legal-builder-hub `cold-start-interview` skill in anthropics/claude-for-legal. It says that the profile gets better as the user works with the plugins. When a skill's output feels off, that is usually a position to tune, and the output will say which one. The user can say "update my playbook to prefer X" or "change my escalation threshold to Y", and the relevant skill will write the change.